vAST stands for viaNexus Agentic Service Technology. It powers the MCP (Model Context Protocol) server of viaNexus, a financial data marketplace. viaNexus describes that server as delivering an agent-ready financial data layer built for large language models (LLMs) and autonomous AI agents. The environments it names are Claude, Cursor, ChatGPT and custom Python/TypeScript environments.